**Q: One of my agent's tools returns about 100 KB per call. Will all of that end up in the hillclimb HTML report?**

Only part of it will. The hillclimb eval report in the Claude API skill embeds transcript data in `report.html`, and any tool payload over 24 KB is clipped in that embed. Along with the shortened payload, the embed includes a pointer to the trace file. A 100 KB result is well past the limit, so a reader of the report sees the clipped version and follows the pointer for the rest. Keep the trace files available if reviewers will need to inspect those large tool payloads in full.